**No `text` block ahead of the tool call while a slow job runs**

An application on the Claude Messages API may show users only the `text` blocks of each response and find a status remark missing while a build runs. In async tools, where a slow call gets a `running` result first and its outcome afterward, the model (`claude-opus-5-6`, for instance) may write something and then pause for a result. Delivery of those words in a `text` block isn't guaranteed when the call that follows them is `wait`.